Before signing a contract with a new supplier, a procurement officer named Adaeze wants to know whether the firm is registered, who really stands behind it and who runs it. Checking one person's passport would not answer those questions, because the subject is a company. The Didit plugin in the Claude marketplace treats business verification as its own capability. According to its listing, the Didit MCP server, which gives Claude access to Didit's identity and fraud tools over natural language, verifies businesses with registry lookups, beneficial owners and officer data. Those three items line up with Adaeze's questions: the registry lookup for the firm's record, beneficial owners for who ultimately owns it, and officer data for who holds its offices.